Cataloguing a plugin by level and pillar

Devon, an IT administrator at a school district, keeps a spreadsheet of the add-ons that staff want to use with Claude. One column records how each add-on classifies itself and what it claims to enforce. A colleague has asked for the one that checks token usage, and Devon needs to fill in that row.

The plugin is Token Efficiency Audit, in the Claude marketplace. Its listing calls it a "SOSA Level 3 plugin" and says that it "Enforces the Orchestrated pillar's efficiency requirements (O6)."

Devon therefore enters three details: the level is SOSA Level 3, the pillar is Orchestrated, and the efficiency requirements carry the label O6. He marks all three as the listing's own description of the plugin.